**The 30-second MCP connection limit**

Thirty seconds is the default time that the Claude Agent SDK allows for connecting to a Model Context Protocol (MCP) server listed in `options.mcpServers`. The limit covers stdio, HTTP and SSE servers. A server that starts slowly can be given longer through an environment variable measured in milliseconds, so 45 seconds is written as `45000`:

```bash
export MCP_TIMEOUT=45000
```

The variable's name is `MCP_TIMEOUT`.